A development associate feels awkward admitting how clumsy his monthly data routine is. In the planning template he plans to hand to Claude, he softens it to two words: "takes forever."

That phrase isn't helpful to Claude, since it names no step that could be changed. When describing workflow problems to Claude in Claude.ai, users should be honest about what's broken and avoid self-censoring. A concrete version reads: "requires manually copying 200 donor records from Salesforce into Excel, then reformatting each one." This gives Claude a specific inefficiency to address, with the systems, the volume, and the manual work all visible.

The more candid the account of the pain points, the better the solution Claude can design. The associate deletes his two words and writes out what he actually does, including the steps he finds embarrassing.